The Claude Tag Stripe connector reaches new and existing threads differently. A new thread picks up the connector on its own, with no extra step. An existing thread needs a prompt: ask Claude to use the service by name, meaning that the message mentions Stripe. In both cases the thread is in a channel where the connector is on.